**Code review: a model update that drops the US pin**

The change under review updates the model id of a Claude Managed Agents agent through the Python SDK. The agent was created with `inference_geo` set to `"us"`, which pins its model requests to US inference.

```python
BETAS = ["managed-agents-2026-04-01"]
MODEL = "claude-sonnet-5-5"

updated = client.beta.agents.update(agent_id, model={"id": MODEL}, betas=BETAS)
```

**Blocking: this call clears the pin.** `agents.update` does not merge the `model` object with the stored one. It replaces it as a whole, so a `model` sent without `inference_geo` leaves the agent unpinned. Its model requests would then follow the workspace's `default_inference_geo`, resolved each time a request is served, and a later edit to that default would reach running sessions. Restate the geography in the same call:

```python
updated = client.beta.agents.update(
    agent_id,
    model={"id": MODEL, "inference_geo": "us"},
    betas=BETAS,
)
print("restated:", updated.model.inference_geo)
```

**Suggestion: verify on a session as well.** Sessions snapshot the agent's config at creation, which makes the pin readable under `session.agent.model`. Reading it confirms the geography that the session's turns are bound to, independent of the current workspace default:

```python
session = client.beta.sessions.create(
    agent=updated.id,
    environment_id=environment_id,
    betas=BETAS,
)
print("session pin:", session.agent.model.inference_geo)
```

**Dependency check.** The typed `inference_geo` field requires `anthropic>=0.121.0`, so the project's requirements should state that minimum. The `BETAS` list is already correct, because the field is covered by the standard `managed-agents-2026-04-01` beta header.